**Keeping data unshared, checking answers, delegating workflows**

How can a researcher get an AI's help analyzing sensitive data while never handing over the data itself? How does one request an answer that exposes its code, assumptions and sources so it can be verified? And once a whole workflow has been delegated, how is the trustworthiness of its output tested? Those three skills are what the Claude Academy course AI Fluency for Scientists (beta) teaches by its end.